**Q: My first Claude Agent SDK query ran with a session store. To pick the conversation back up, I assume `resume` alone is enough?**

Pass both. Resuming from a store takes a new `query()` call with the same store and with `resume` set to the earlier session's ID:

```typescript
options: { sessionStore: store, resume: sessionId }
```

```python
options=ClaudeAgentOptions(session_store=store, resume=session_id)
```

Given that pair, the Claude Agent SDK reads the transcript out of the store rather than from the local filesystem, and the agent continues with everything from the earlier call in context. If the first prompt listed the files under `src/`, a second prompt such as "Summarize what those files do" gets a summary of those files. Run the resume from a working directory that matches the original run's, because the store key encodes that directory.